Does your code edit earlier turns or discard some thinking blocks before the next request? Both habits should stop on Claude Opus 5.6 if the Messages API code was written for Claude Sonnet 5, Claude Sonnet 5.5, or Claude Opus 4.1, 4.5, 4.6, 4.7, 4.8, 5, or 5.5. Past turns stay as they were, and all thinking blocks are returned to the API. A model change partway through a conversation calls for the full history too, whichever model you started on.